**Q: Which financial ties does an investigator have to declare under Anthropic's clinical-trial-protocol skill? Are there dollar thresholds?**

Four disclosable financial interests are listed in the skill's conflict of interest policy, and two of them carry thresholds:

1. Compensation to the investigator where any payment is tied to the study outcome.
2. A proprietary interest in the product, such as a patent, trademark, copyright or licensing.
3. An equity interest in the sponsor exceeding $50,000.
4. Significant payments of other sorts exceeding $25,000 annually for services not directly related to the study.

The policy follows 21 CFR Part 54 (Financial Disclosure by Clinical Investigators). It appears in Section 10.12 of the preliminary protocols drafted by the skill, which is published in the anthropics/healthcare GitHub repository and is not legal or regulatory advice.